The Claude Tag Get Bundle endpoint, in the Claude API's beta organization API, has four specific error codes, and each one comes with HTTP status 403:

- `api_key_scope_missing`
- `claude_tag_writes_not_enabled`
- `compliance_configuration_restricted`
- `organization_level_scoped_api_key_required`

The code is the value of `error.details.error_code` in the response body. General HTTP errors of the Claude API are possible as well.